**Is there a request-by-request view on Claude Platform on AWS? Totals aren't enough; I want to see which model and workspace each call used.**

Yes, the **Logs** page in the Claude Console shows that. It lists per-request metadata such as time, model, workspace, token counts, and status, so you can see which model and workspace a given call used and how it ended.

Two limits apply. The page requires the Admin role, so select **Admin** rather than **Developer** when you sign in from the AWS Console. Log entries also do not include prompts or responses, which means you'll see a request's token counts but not its text.